# Which version of the Anthropic SDK for Rust does an admin dashboard need?

A Rust dashboard that reports on an organization's usage depends on fields that appeared in different SDK releases. Match each requirement to the release that added it.

**Introduced in 0.2.0 (2026-12-16):**
- each user's tagged request count in the analytics users report
- plugin IDs in organization plugin analytics
- the IAM user and root user caller types for Amazon Bedrock

**Introduced in 0.3.0 (2026-12-18):**
- Claude Science as an option in the product filter of the usage and cost reports
- counts of connector file uploads and downloads in user analytics
- `none` as a value of a Workspace's `safeguards_storage`, which stands for zero data retention
- the error code `schema_compilation_rate_limit_exceeded`
- resource-named ID fields in Claude Tag delete responses, with `id` deprecated

**Introduced in 0.4.0 (2026-12-21):**
- resource-named ID fields in more delete responses, again with `id` deprecated

**Introduced in 0.5.0 (2026-12-22):**
- creating and renaming Claude Tag Bundles
- Claude Tag Bundle credentials and domains

A dashboard that filters cost reports by Claude Science and shows per-user tagged request counts needs the additions of both 0.2.0 and 0.3.0. One that also renames Claude Tag Bundles needs 0.5.0.

If the dashboard consumes webhooks, note a removal too: version 0.3.0 took out five webhook events that were never sent, so handlers written for them can be deleted.